The `profile` scope makes Sign in with Claude, a Claude Platform beta, return the user's name. It is an addition to `openid email`, the pair that provides the user's identity and email address. In the Python dictionary used to build the authorization URL's query string, the scope entry becomes:

```python
"scope": "openid email profile",
```